**Q: Should I copy `baseline` into a dummy `v1` folder so the claude-api skill's eval report has two things to show?**

Skip the copy. With a single baseline variant on disk, `report.html` renders as a pure eval viewer, which is its normal state at the end of `/claude-api build-eval`.

What you see depends on the builder. The full viewer, from `build-report.mjs`, gives a per-case table with click-through transcripts. The lite report, from `build-report-lite.mjs`, gives the per-case table with links to the trace files. Either lets you go through the baseline case by case. Create `v1` when you have a real change to measure, such as a rewritten prompt, and rebuild the report then.